**Prompt injection risk in Claude Cowork**

Prompt injection attacks remain a non-zero risk in Claude Cowork. The product has unique risks for two reasons: it is agentic, and it has internet access. Anthropic has implemented safety measures, including model training and content classifiers, but these do not eliminate the possibility of an attack. Team and Enterprise organizations using Cowork should account for that remaining risk.